A community radio station keeps a second machine running its Docker Compose link between Claude and the playlist server. The volunteer developer has only ever checked the certificate on the original machine and assumes the other follows along.

It doesn't. In a Docker Compose deployment of a Claude Enterprise MCP tunnel on the setup token or your own CA option, renewal happens on the first host alone, on the daily schedule from setup. An added host keeps its old server certificate until you copy the new one to it.

The certificate is the file `data/tls.crt`. From the install's deployment directory on each host, this command prints the expiry date:

```bash
sudo openssl x509 -in data/tls.crt -noout -enddate
```

If the second machine shows an earlier date than the first, the developer copies the renewed certificate over, and repeats the copy after every renewal.